**Question.** Our data team built an Agent Skill in-house, and its `SKILL.md` links to three other markdown files. Since it's ours, can I just review the main file and approve it?

**Answer.** No on both counts. The eight-step enterprise review checklist for Agent Skills is completed before deploying any Skill, whether it comes from a third party or from an internal contributor, so in-house authorship doesn't exempt it.

Step one asks you to read all Skill directory content. That covers `SKILL.md`, every markdown file it references (your three included), and any bundled scripts or resources. The remaining steps verify script behavior in a sandbox, check for adversarial instructions, network calls and hardcoded credentials, list the tools and commands used, confirm where external URLs point, and look for data exfiltration patterns.